**Models are sorted: every agent I use supports async tools. My SDK install is some months old, though. Does that matter, and is anything else missing?**

It does matter. Running a Claude Managed Agents session with async tools, the beta feature that lets an agent keep working while tool calls run, requires the latest version of the SDK. If you work from the command line, you need the latest version of the CLI instead. Upgrade before you start.

The remaining requirement is an agent environment. You refer to it when you create the session, which in Python looks like this:

```python
session = client.beta.sessions.create(
    agent=agent.id,
    environment_id=environment.id,
    async_tools={"type": "enabled"},
)
```